**Q: One colleague says a Fable advisor adds 3.5 points to Opus on coding tasks, another says under 2. Who's right?**

Both, because they are using different baselines. An advisor is a second model that the working model (the executor) consults during a task. On Anthropic's internal agentic-coding benchmark, a Claude Opus 5.5 executor at `high` effort with the released Claude Fable 5.1 as advisor scored 90.1% for $2.92 USD per attempt.

Claude Opus 5.5 alone at the same `high` effort scored 88.4% for $1.38 USD, which makes the gain 1.7 points. Claude Opus 5.5 alone at `medium`, its default, scored 86.6% for $0.84 USD. Against that baseline, the pairing bought 3.5 points for about 3.5 times the money.